When Claude Code is set up to run through a cloud provider and that provider's CLI isn't authenticated in the current shell, a credential-loading error is the likely sign. The wording depends on the provider. Microsoft Foundry shows `ChainedTokenCredential authentication failed`. On Google Cloud's Agent Platform the message is `Could not load the default credentials`, while Amazon Bedrock gives `Could not load credentials from any providers`. Seeing any of these is a reason to check the provider CLI's sign-in state in that same shell.